**Q: I maintain one repository and I'm not an Owner or a Claude Ship admin. Am I stuck filing a request to get Claude Approvals turned off for it?**

Not necessarily, because Claude Approvals can be turned off for one repository without either role. Delete every policy file from the repository's default branch, including the root one at `.claude/approvals.yml`. If your organization has an organization policy, also add the following to the `paths` of each of its rules, in that policy's config repository:

```yaml
"!org:<repository>/**"
```

Before deleting anything, turn on **Dismiss stale pull request approvals when new commits are pushed** where GitHub requires approvals, and remove **Claude Approvals** from the required checks. Afterward, dismiss Claude's approving reviews on open pull requests.